**Fairly new to the Ruby SDK here. My tool-using bot has very long chats, and a tutorial shrinks them with `compaction_control: {enabled: true, context_token_threshold: 100_000}`. What should I write on the current version?**

That tutorial is out of date. The Claude Ruby SDK version for API version `2026-10-21` has no `compaction_control:` option. Use server-side compaction, a beta in which the API summarizes the conversation when it reaches a token threshold:

```ruby
runner = client.beta.messages.tool_runner(
  # ...
  betas: ["compact-2026-01-12"],
  context_management: {
    edits: [{type: :compact_20260112, trigger: {type: :input_tokens, value: 100_000}}]
  }
)
```

The trigger's `value` plays the role of `context_token_threshold`, so this compacts automatically at 100,000 input tokens. You can pick another number, provided it is at least 50,000 tokens.